Claude Models on Google Cloud (Anthropic managed) doesn't use API keys, so you don't need an Anthropic API key to call Claude through it. Google Cloud handles access, and you sign in with your Google credentials. The Python SDK client resolves those credentials itself, which is why it is created without a key:

```python
from anthropic import AnthropicGoogleCloud

client = AnthropicGoogleCloud()
```